**Questions and answers: new return types in the Claude C# and Java SDKs**

The C# SDK v13 and the Java SDK v3 belong to the move to Claude API version `2026-10-21`. Each changes the type of values that application code reads.

**How do I tell which kind of content block I have in C#?**
Call `Value()` on the `Type` of the union class (the class that wraps several variants), as in `block.Type.Value() == ContentBlockType.ToolUse`. The property is an `ApiEnum<string, T>`, with one enum member for each variant. The v12 form, `block.Type.GetString() == "tool_use"`, relied on it being a `JsonElement`.

**What if a type arrives that my C# SDK version has no member for?**
`block.Type.Raw()` still gives you the string.

**Did every `Type` property change?**
No. Unions such as `ContentBlock` and `RawMessageStreamEvent` changed, whereas a variant such as `TextBlock` keeps a `JsonElement`. Where a union is told apart by `Name` or `Command`, as with `BetaMemoryTool20250818Command.Command`, that property becomes an `ApiEnum<string, T>`.

**How does Java v3 report that an `AnthropicBackend` has no API key?**
It uses an `Optional<String>`. In v2, `apiKey()` and `authToken()` returned a `String` that was `null` when no credential of that kind existed.

```java
Optional<String> apiKey = backend.apiKey();
if (apiKey.isPresent()) {}
```

**Which other Java getters kept their names but now return an `Optional`?**
They are `BedrockBackend.apiKey()`, `BedrockBackend.awsCredentialsProvider()`, `McpResourceFile.filename()`, `McpResourceFile.mimeType()`, `CredentialSource.detail()`, and `HttpRequest.body()`.